**How a caller supplied part of Claude's reply in advance**

With Claude 3-era models, a developer using the Claude API could write text into Claude's side of the exchange before Claude responded. The developer added a message whose role was assistant and put the text in that message's `content` parameter. This is called pre-filling the response. The Claude Cookbook RAG guide's evaluation of July 2, 2024 gave it as the reference answer about the `content` parameter, for the models of that period.